Wet-lab scientists and PIs (principal investigators) adopt the product close behind the computational and dry-lab biologists it was built for first. That finding comes from Anthropic's early-access program for Claude Science, its agentic research app. According to Anthropic, the app widens what these researchers can do computationally, just as Claude Code did for people who are not engineers.